A graduate student, Tomasz, attaches a folder of survey files from S3 to his agent's sandbox, and his request to start the run now comes back with a 400 error. The same agent worked yesterday, when only a memory store was attached.

The likely cause is the agent's tool list. In Claude Managed Agents on Amazon Bedrock, a session created with a sandbox resource of any type but `memory_store` requires an agent that has the `read` tool enabled. Without it, the create-session request fails with a 400 error:

```
POST /anthropic/v1/sessions
```

A memory store is the one exception, which explains why yesterday's request passed. An S3 mount, an S3 object or a sandbox path each triggers the check. Tomasz should make sure the session's agent has `read` enabled and then create the session again.